A bench immunologist knows exactly what she wants to ask of her institute's data, but she can phrase it only in the language of biology. Turning that question into something that runs against a specialized dataset means waiting for someone with technical skills.

Manifold, a company whose stated mission is to power "faster, leaner life sciences," says it has built AI agents for this gap. According to Manifold, building with Anthropic's Claude enabled it to develop agents that translate questions "in the semantic space of scientists" into execution "in the technical space of specialized datasets and tools." Put simply, the question is posed in terms of scientific meaning, and the agent converts it into work carried out on the datasets and tools. The description is Manifold's own, and it appears on Anthropic's Claude for Life Science Teams page.